**Q: I'm writing a splitter that chops our backlog into chunks before sending it to Claude's Message Batches API. It only counts rows right now. Is that enough?**

Counting rows covers one of two limits. A single batch in the Message Batches API can hold up to 100,000 requests or 256 MB, so the splitter should track total size as well as request count and start a new batch before either limit is crossed.

Which limit applies first depends on your data. With very short prompts, the 100,000-request ceiling tends to be the constraint. With long documents in each request, 256 MB can be reached with far fewer requests. A backlog of 150,000 short prompts, for instance, needs at least two batches on count alone.